**Finance hasn't signed off on any spend yet. Is our Claude API latency investigation blocked until they do?**

Only its last part. Timing a change means sending real, billed Claude API requests, so that step needs approval. Reading the code that calls the API, going through timing logs you already have, and working out where the time goes are all unbilled.

Finish that analysis now and leave the paid measurement as a single step ready to approve. `/claude-api latency-optimize` works this way when it is left to run with no budget: it does everything unbilled and runs nothing billed without a yes. Until the timing actually happens, don't promise anyone a number of seconds, because a gain counts only once it has been measured.